**Plugin names in Claude Code command messages (2.1.333)**

Command messages in Claude Code changed in two ways in version 2.1.333, both concerning how a plugin is named. First, when a command's built-in plugin is off or not running, the message shown now gives the plugin's name in the form that `/plugin`, the plugin management command, lists it. Second, a command's answer now names only the plugin that wrote that answer.